**I've supported Claude Code plugins for a while and keep seeing codes like ELOOP, ESTALE and EACCES after "path couldn't be checked". What does each one call for?**

The code is what the operating system returned when Claude Code asked whether the plugin path exists. Common causes and fixes:

- `ELOOP`: a symlink in the path points at itself or forms a loop. Replace a self-pointing link with a real folder, or delete it.
- `EIO` or `ESTALE`: the path is on a network mount that is broken or stale. Remount the share.
- `EACCES`: a directory above the path denies you permission to traverse it. Restore your execute permission on the directories above the path.

Afterward, run `/reload-plugins` or restart Claude Code to load the plugin or component.